Five documents marked `freely_assignable` beside 195 marked `consent_required` deserve a second look, because those five either genuinely differ or were misclassified. A division of 180 `consent_required` to 20 `consent_not_unreasonably_withheld`, by contrast, is probably real. These two illustrative splits explain the cluster check applied to `classify` columns, whose answers come from an options list. The check belongs to the normalization pass in the `/tabular-review` skill of the corporate-legal plugin (anthropics/claude-for-legal on GitHub).